**GitLab in Claude Tag**

GitLab is connected to Claude Tag by an admin, using an access token. Once connected, Claude works through the GitLab API: it reads projects, manages issues, and comments on merge requests in response to requests made from Slack. This differs from the GitHub connection, which is the one that lets Claude clone a repository.